**I'm new to this and a bit confused. If I connect Vani to Claude, do I still have to jump over to Vani and drag shapes around myself, or can I just explain what I want?**

You can explain what you want. The Claude marketplace listing for Vani by Zoho says that once Vani is connected to Claude, you "build your workspace by describing it." You state what you need in the conversation, and your Space, meaning your Vani workspace, takes shape from that request. The listing names diagrams, shapes, text, connectors and Kanban boards as things that can be built this way, and adds "and more." It also says this happens "without leaving the chat," so by the listing's account the building is done from the Claude conversation itself.